Yesterday a car rental company's desk assistant could check which vehicles were free. This morning the session runs normally but has none of the fleet tools, which come from an MCP server.

Self-hosted Claude Managed Agents behaves this way when a session can't reach an MCP server: the session carries on without that server's tools. Getting them back takes up to three steps, in this order:

1. Correct the connection or authentication failure that kept the session from the MCP server.
2. Send the session a message. The Managed Agents server retries most failed connections on each turn, so the fleet tools may return in the same session.
3. Start a new session if the tools are still missing. Some failures are never retried, so more messages to the old session won't help with those.